`fit_check`, under `stock` in the geometry estimate contract of Anthropic's claude-for-manufacturing plugin, records whether the part fits its raw material. The worked example (sample data) cuts a rectangular section from round bar. It adds the cleanup allowance to each side, compares the resulting diagonal with the bar diameter, and records a marginal fit as `fits: true` plus a warning `flag`:

```yaml
  fit_check:
    part_envelope: "2.000 x 1.250 in section"
    cleanup_allowance: "0.050 in per side, plant standard (Plant context)"
    fits: true
    flag: "Section with cleanup is 2.100 x 1.350 in, diagonal 2.496 in, against 2.5 in bar: fits with 0.004 in on the diameter. Any bar at the low end of its size tolerance will not clean up."
```